**For cost reporting, I'd like to stop my runtime clock at the moment the agent refuses or hits an error. Would that match what Claude Managed Agents records with async tools on?**

It could undercount. In a Claude Managed Agents (beta) session with async tools, the agent makes tool calls from short scripts that it writes, and those scripts can stay open after a refusal or an error stops the agent. Open scripts can keep the session `running`, and runtime accrues for as long as they work.

A pause isn't a safe place to stop the clock either, since runtime can also accrue while the server has the scripts paused. Base your estimate on time in the `running` status, which is when session runtime accrues, and not on the end of the agent's turn.